**Same text, more tokens after migrating**

Output that fit within a `max_tokens` limit tuned for Claude Sonnet 4.6 might be cut off on Claude Sonnet 5, even when the text is equivalent. Identical text counts as roughly 30 percent more tokens on the newer model, with the precise figure varying by content and workload shape. The reason for the higher count is the new tokenizer in Claude Sonnet 5.